**Q: I'm writing a guard in front of my send function for Claude Managed Agents (beta). What should it check before letting an event through?**

Check for two states. In any other status, `client.beta.sessions.events.send()` can enqueue new events at any time.

- `stop_reason: requires_action`: a call is waiting on your client.
- `budget_reached`: the session is paused at its budget.

In both, the session accepts only settle events, and a `user.message` returns a 400. At the budget cap the settle events are `user.tool_confirmation`, `user.tool_result`, `user.custom_tool_result` and `user.interrupt`; anything that starts new work is refused. If you use async tools, loosen the first check, because a session waiting on your client then usually accepts a `user.message` too.